Reviewing a pull request for a car-repair diagnosis chat on Claude Mythos 5.1, a senior engineer wants a short checklist that keeps Claude's earlier reasoning usable across turns.

Claude Mythos 5.1 has preserved thinking. Whenever thinking blocks are sent back, the Claude API runs a prefix check on `system`, `tools`, and the earlier messages. An append-only integration keeps the blocks valid through three habits:

1. Return every assistant turn exactly as the API produced it, including thinking blocks whose text is empty.
2. Build `system` and `tools` a single time per conversation, and send that copy with each request.
3. Place each update in a new message at the end, and leave it there afterward.

With these habits, no further change is needed provided nothing rewrites the requests on the way. Code that uses the MCP connector must also pin each server's tool list.